# How to set up a Zoom WebSocket event subscription

These steps follow the quick start in the `setup-zoom-websockets` skill of the partner-built Zoom plugin for Claude, found in Anthropic's knowledge-work-plugins repository. A WebSocket subscription lets an application receive Zoom events over a persistent connection.

**1. Create the app.** In the Zoom Marketplace, create a Server-to-Server OAuth app and copy its Account ID, Client ID and Client Secret. The app, these three credentials and a WebSocket subscription with events enabled are the prerequisites. The zoom-oauth skill covers complete authentication flows.

**2. Enable the subscription.**

1. In the app, go to **Feature** → **Event Subscriptions**.
2. Add an Event Subscription.
3. Select **WebSockets** as the method type.
4. Pick the events to subscribe to, for example `meeting.created` and `meeting.started`.
5. Save. An endpoint URL is generated.

**3. Request an access token.** Send a POST to `https://zoom.us/oauth/token` with content type `application/x-www-form-urlencoded`. The body carries `grant_type` set to `account_credentials` and `account_id` set to your Account ID. The `Authorization` header is `Basic` followed by the base64 encoding of `CLIENT_ID:CLIENT_SECRET`. Read the token from the `access_token` field of the response.

**4. Build the connection URL.** The WebSocket URL comes from your subscription settings, and the quick start shows it in this form:

```javascript
const wsUrl = `wss://ws.zoom.us/ws?subscriptionId=${SUBSCRIPTION_ID}&access_token=${accessToken}`;
```

Both the subscription ID and the access token travel as query parameters.

**If something fails,** the skill directs you to its 5-Minute Runbook, `RUNBOOK.md`, before you begin deep debugging.